**Starting real outreach from Common Room**

Placing contacts into a cadence, flow or sequence in Apollo, Gong, Groove, HubSpot, Nooks, Outreach, Salesloft, Smartlead or Zoom Engage causes messages to go out now and to continue on the sequence's schedule. The contact-actions skill in the partner-built Common Room plugin assigns this goal to the action named enroll_in_sequence and marks it as one that sends messages.